A team is moving its agent sandboxes from a self-managed cluster to GKE, and Daniel plans to paste the old permission list into the new namespace. The list was written for `cma-dispatcher` on the claim path (`-claim-mode sandbox_claim`). It will not fit, because the GKE add-on's admission policy bans every kubelet-issued credential in a sandbox pod, so GKE needs the direct path, `-claim-mode direct`.

On the direct path the dispatcher creates each Sandbox itself from a template, along with a Secret that holds a fresh per-sandbox nonce the pod presents as its identity. In place of the claim path's grants, it needs these:

| resource | verbs |
|---|---|
| `sandboxes` | create, get, list, watch, patch, delete |
| `sandboxtemplates` | get |
| `secrets` | create |

Compared with the claim path, `sandboxes` gains create and delete. If Daniel installs with the chart, setting `platform: gke` adds these grants to the chart's Role.